# Decision guide: restricting the Anthropic hosts that a self-hosted Agent Proxy allows by default

Sessions behind Claude Code's self-hosted Agent Proxy can reach a few Anthropic hosts, such as `code.claude.com` and the Artifact host `*.frame.claudeusercontent.com`, even when no Claude Tag bundle allows them. A bundle holds the domain entries that allow, limit, or block hosts for the sessions it applies to. Choose a control by the goal.

**To keep a host but narrow it**, add a domain entry that limits its methods or paths. This matters for the Artifact host and `code.claude.com`, where requests by default aren't confined to `GET` and `HEAD` and may carry a body. Once the entry exists, sessions that the bundle applies to get only what your bundles allow for that host.

**To block a host for a bundle's sessions**, add it to the bundle as a blocked domain, which overrides the default there. Two cautions apply. If a different bundle allows the same host, check which entry takes precedence. A block on `claude.com` without a path pattern covers every path on it.

**To extend that block to personal-account sessions outside Slack**, turn on the bundle's **Everywhere** switch. Sessions on claude.ai/code and cloud scheduled tasks that use a person's own claude.ai account get the block when the switch is on.

**To block a host whether or not a bundle applies**, write a request hook for the proxy and check how it matches hosts.

**To remove the Artifact tool**, don't rely on a host block, which leaves the tool on. Set this on the runner:

```bash
CLAUDE_CODE_DISABLE_ARTIFACT=1
```